Gabriel built an MCP (Model Context Protocol) server that files maintenance tickets for a property company. Partway through a task it sometimes needs a building number or a priority, and his workaround has been to fail with a message asking the user to start over with more detail.

MCP elicitation, which Claude Code added support for in 2.1.76 (March 14, 2026), matches this need. It lets an MCP server request structured input mid-task through an interactive dialog, using either form fields or a browser URL. Gabriel's server can ask for the missing values in form fields while the task is underway.

That release also added two hooks, `Elicitation` and `ElicitationResult`, which intercept and override responses before they are sent back to the server.